**Code review: reusing a request builder for a message batch**

The pull request under review adds an overnight job to a support-ticket product. The product uses Linked billing, a beta feature of Claude Platform OAuth that lets a customer pay for Claude usage through their own Claude organization. Its shared builder adds a `billing_policy` field that marks each request for the customer to pay. The new Python job reuses that builder for Message Batches:

```python
# build_request is the team's own helper; it returns a dict
batch_items = [build_request(ticket) for ticket in tickets]
```

**Comment 1 (blocking).** Message Batches can't bill a linked customer, and every item here is marked for one. Each would come back with the result `errored` and an `invalid_request_error`. Neither we nor the customer would be billed for those items, but no ticket would be processed either.

**Comment 2 (suggested fix).** Batch requests have to be ones that our organization pays for. There are two ways to do that: set `bill_to` to `self`, or leave `billing_policy` out. Dropping the field is the smaller change:

```python
def self_paid(request):
    return {k: v for k, v in request.items() if k != "billing_policy"}

batch_items = [self_paid(build_request(ticket)) for ticket in tickets]
```

These requests are then billed to us as usual, so the job's cost belongs in our budget.

**Comment 3 (minor).** The beta header `user-profiles-billing-2026-10-01` is required only on requests that send `billing_policy`. With the field removed, this job doesn't need it for Linked billing.

**Comment 4 (check before merge).** The fix assumes that Anthropic hasn't limited our organization to billing customers. An organization under that limit must bill every model request to a linked user profile, the record that stands for a customer, and it can't use Message Batches.